**Reading an entry that disables `zoom` and enables caching**

`configs` and `cache_control` each do one job in this declaration of Claude's computer use toolset:

```json
{
  "type": "computer_toolset_20260801",
  "configs": {
    "zoom": { "enabled": false }
  },
  "cache_control": { "type": "ephemeral" }
}
```

The `configs` part withholds `zoom`, the member tool that captures a screen region at full resolution, which suits an environment with no implementation for it. The `cache_control` part marks a prompt caching breakpoint at the toolset definition. Both are optional parameters of the same entry in `tools`.